In MCP (Model Context Protocol), a prompt is a set of user and assistant messages that an MCP server defines and an MCP client can use. Three qualities are expected of these prompts: they should be high quality, they should be well-tested, and they should be relevant to the overall purpose of the server that offers them. One example is a server prompt named "format", which rewrites the contents of a document in Markdown format.